**`TextBlock#parsed` in the Anthropic Ruby SDK**

`TextBlock#parsed` exposes parsed structured output directly on a text block of Claude's response. It is an alternative to `message.parsed_output` for requests that set `output_config`, the parameter that constrains the reply to a schema. Select the text blocks with `grep(Anthropic::Models::TextBlock)`, take the last one, and call `parsed` to get the model instance. If parsing fails, `parsed` contains `{error: "error message"}` in place of that instance.

```ruby
text_block = message.content.grep(Anthropic::Models::TextBlock).last
text_block.parsed  # Returns the parsed model instance
```